Getting a Micro Frontend (MFE) app to load and display inside a DataHub instance requires configuring that instance. A user might want the MFE registered with DataHub, shown in the nav sidebar, or given config for local dev. The DataHub Skills plugin from the Claude marketplace handles requests of this kind through its skill `datahub-mfe-configure-app`.